**How do I rename an External Storage bucket entry in my Anthropic organization?**

Use the Update External Storage endpoint, a beta organization endpoint in the Claude API:

```
POST /v1/organizations/external_storage/{external_storage_id}
```

It does two jobs: it gives an External Storage a new name, or it removes the name it currently has. External Storage is a storage bucket in your organization's own cloud account that Anthropic writes inference data to. Put the storage's ID in the path and send `display_name` in the JSON body. A string renames the storage, and `null` clears the name. Note that the method is POST.